The Claude in Chrome side panel became a Claude Cowork session, as Anthropic announced on August 12, 2026. Claude in Chrome is a browser extension that lets Claude see and act on web pages. Its side panel now runs the same Claude Cowork session that people use on desktop, web, and mobile when they have longer, multi-step work to do.